A Claude Enterprise member who switches model or effort mid-conversation, then finds the next chat back on the organization's default (or on a newer default if it has since moved), is seeing the effect of "Always start with the default model and effort level." It works across chat, Cowork, Claude Code, Claude for Office, Claude Design, and Claude Science. Members with Auto via the beta model router are handled differently: on web and desktop, their new unified Claude experience chats open on Auto, even after switching models in the previous chat.